**`components/VideoSession.vue` in the Zoom plugin's Vue 3 example**

`components/VideoSession.vue` is the Vue 3 Composition API component that the Zoom plugin for Claude (anthropics/knowledge-work-plugins) uses to show the Zoom Video SDK in Vue. Written with `<script setup lang="ts">`, it imports `ZoomVideo`, `VideoClient`, `Stream` and `VideoQuality` from `@zoom/videosdk`, declares `topic`, `signature` and `userName` as props, and keeps five pieces of state in `ref()`s.

```vue
<script setup lang="ts">
import { ref, onMounted, onUnmounted } from 'vue';
import ZoomVideo, { VideoClient, Stream, VideoQuality } from '@zoom/videosdk';

const props = defineProps<{
  topic: string;
  signature: string;
  userName: string;
}>();

const client = ref<typeof VideoClient | null>(null);
const stream = ref<typeof Stream | null>(null);
const isJoined = ref(false);
const videoContainer = ref<HTMLDivElement | null>(null);

// Reactive participants list
const participants = ref<any[]>([]);
</script>
```